An error tool result that takes 325 seconds to arrive is what to expect from a self-hosted Python SDK worker in the Claude Managed Agents beta when an MCP server that it wraps hangs and the MCP client was given no timeout. The call stays unresolved until those 325 seconds pass. The mechanism that finally ends it is the worker's own tool call limit, which serves as the backstop for Python.